An iframe combined with an event contract based on `postMessage` is one way to integrate Zoom Contact Center on the web. It stands apart from the in-client Contact Center App and from the external website embed. The partner-built Zoom plugin for Claude, published in Anthropic's knowledge-work-plugins GitHub repository, lists this approach third in its contact-center/web skill and identifies it as Smart Embed.